Multiplying all tokens by one rate misprices a Claude API task, because five categories bill differently. Writing to the 1-hour prompt cache costs twice the input price, and writing to the 5-minute cache costs 1.25 times it. Cache reads carry a model-specific price, while uncached input and output each have their own rate. Price the five counts separately for each request, then add the requests together. The counts come from each response's `usage`, and the aggregate is available from the Usage and Cost Analytics API.